**`response.content` after a switch to adaptive thinking**

`response.content` holds the content blocks of a Messages API response in the Python SDK. With adaptive thinking (`thinking.type` `"adaptive"`) on a model such as Claude Opus 4.6, it may or may not include a thinking block, since thinking happens when the request calls for it. Code written for extended thinking that expects thinking in every response needs updating. Selecting by type works in both cases:

```python
for block in response.content:
    if block.type == "text":
        print(block.text)
```